Clicking a search box, typing a query and pressing Enter can arrive together in one Claude API response when the browser use tool is enabled. These calls look like parallel tool use, yet they must not run concurrently, because later steps usually depend on earlier ones. Execute them one after another, then answer them all in the next `user` message, giving each call its own `tool_result` with `toolset_name`. A multi-call turn of this kind in `browser_toolset_20260801` is called a batch action.

```json
{
  "role": "assistant",
  "content": [
    {
      "type": "tool_use",
      "id": "toolu_01D7FLrfh4GYq7yT1ULFeyMV",
      "name": "left_click",
      "toolset_name": "browser",
      "input": { "target": { "type": "ref", "ref": "ref_3" } }
    },
    {
      "type": "tool_use",
      "id": "toolu_01Ez4kLb1nQ2vXo8sJ9pWm3c",
      "name": "type",
      "toolset_name": "browser",
      "input": { "text": "install" }
    },
    {
      "type": "tool_use",
      "id": "toolu_01FkP8rTz6uYh2mNq4LsXw7v",
      "name": "key",
      "toolset_name": "browser",
      "input": { "text": "Enter" }
    }
  ]
}
```